# Decision guide: where to put Claude Code's `spellcheck` setting

The `spellcheck` setting turns on underlining of misspelled words in Claude Code's prompt input. Claude Code reads it from three places only, and the right one depends on who should get the feature and for how long.

| You want spell checking for | Put `spellcheck` in | Reach |
| :- | :- | :- |
| Yourself, everywhere | User settings, `~/.claude/settings.json` | Every project you open |
| A single run | A JSON file passed to `--settings` | That session only |
| Your organization | One of its managed settings sources | Every user who receives those settings |

All three places take the same JSON:

```json
{
  "spellcheck": { "enabled": true }
}
```

**For a single session**, save that JSON in a file such as `spellcheck.json` and start Claude Code with `claude --settings spellcheck.json`.

**For an organization**, remember that the choice is binding. Users who receive managed settings that enable spell checking can't turn it off.

**For one repository**, there is no project-level option. Claude Code ignores `spellcheck` in a project's `.claude/settings.json` and in `.claude/settings.local.json`.

**When several places define it**, exactly one wins. Managed settings come first, `--settings` comes second, and user settings come last. Claude Code never combines fields from two places. Suppose your user settings choose a dictionary through the `language` field and you start a session with a `--settings` file that contains only `enabled`. The `language` in your user settings has no effect in that session, so repeat any field you need in the place that wins.

Whichever place you choose, aspell, hunspell, or ispell must be installed and on the `PATH`.